Priya is writing an internal HTTP wrapper for her logistics company. Its function for removing stored files needs typed arguments, so she has to know which extra request headers to expose and whether any must be forced on callers.

The call she is wrapping is Delete File (`DELETE /v1/files/{file_id}`) from the Claude API's Files API, found in the beta reference. It lists three headers, and all three are optional. `anthropic-version` takes a string, for example `2026-10-21`. `anthropic-beta` takes an array of `AnthropicBeta` values. `anthropic-workspace-id` takes a string.

Priya therefore gives her function three optional arguments, two strings and one list, and sends each header only when a caller supplies it. Authentication is handled separately: the curl example for `api.anthropic.com` sends `Authorization: Bearer $ANTHROPIC_API_KEY`, while the example for Claude Platform on AWS includes `anthropic-workspace-id` alongside its AWS credentials.